Rosa is a Windows systems administrator whose automation is written in PowerShell. She wants Claude Code to work in that shell, and she asks what checks exist for destructive commands, such as one that deletes a whole drive.

Claude Code 2.1.84 added a PowerShell tool for Windows. It was introduced as an opt-in preview, so it had to be turned on rather than being active by default. The documentation is at https://code.claude.com/docs/en/tools-reference#powershell-tool.

On the safety side, the same 2.1.84 release improved detection of dangerous removals of Windows drive roots, with `C:\` and `C:\Windows` among the examples. The following release, Claude Code 2.1.85, improved PowerShell dangerous command detection. Rosa gets both improvements by running 2.1.85 or later.